A firmware team building smart thermostats stores its test plans in Claude Enterprise projects. Their company added its own encryption key in October 2026. In January, an engineer finds that search returns recent plans but misses several uploaded in November, so he starts keeping a spreadsheet of file locations.

A date-specific condition of customer-managed encryption keys (CMEK) on Claude Enterprise explains this. For an organization that added its key before December 10, 2026, content added between key setup and December 10, 2026 might be missing from search until its next update. The November plans sit inside that window.

Updating the affected project files addresses the gap, since files updated after the key takes effect are indexed under the organization's key. This window doesn't apply to organizations that add a key on or after December 10, 2026, though content from the day the key is added can still be missing.